**Worked example: entering an API key during a Claude browser task**

Suppose Dana has a Max plan and is running a browser task with Claude in Chrome. Partway through, a web page asks for an API key, the string that identifies her to a service's programming interface. She could have pasted the key into the chat, but Anthropic's Claude changelog entry of Dec 18, 2026 announced another route for PINs and API keys: a secure form.

Assuming the rollout has reached her account, the steps are short.

1. Dana types the API key into the secure form, not into the chat.
2. After she has typed it, the browser fills the key in on the page.

A page that asked for a PIN would be handled the same way, with Dana typing the PIN into the form and the browser entering it on the page.

Her plan matters here. On the date of the announcement, entry through the secure form was rolling out on Pro, Max, and Ultra plans, so Max was covered. It was also rolling out on eligible Team and Enterprise plans.

Now suppose her colleague Omar is on an eligible Team plan. He was within the rollout too, and he could follow the same two steps in Claude in Chrome or in the built-in browser in Claude Cowork. He could not follow them in the cloud browser, the third browser that supports the form, because Team and Enterprise plans don't include the cloud browser.